On a sticky note in a text editor, DevOps contractor Yusuf keeps the secret credential he plans to use when working with Claude from the command line. He would prefer to handle it the way he handles credentials for his other shell tools, and he wants to know whether Anthropic's terminal tool allows that.

It does. In Claude Code, which lets people use Claude in the terminal to write, review, and ship code, API keys can be managed through environment variables. An API key is the credential Yusuf has been storing, and an environment variable is a named value that the shell makes available to the programs it runs. The Claude Help Center article "Manage API key environment variables in Claude Code" is the guide for him to follow.